**I keep seeing an optional `version` in Claude Managed Agents, once when updating agents and once when creating sessions. Same thing?**

The name is shared, but the jobs differ.

In an agent update (`POST /v1/agents/{id}`), `version` is an optimistic concurrency check. It is compared with the agent's current version, and a mismatch returns a 409. Omitting it applies the update unconditionally.

```json
{"version": 4, "description": "Summarizes pull requests"}
```

In a session's agent reference, `version` selects which agent version the session uses. Omitting it gives you the latest version at session-creation time. With the Python SDK:

```python
session = client.beta.sessions.create(
    agent={"type": "agent", "id": agent.id, "version": 4},
    environment_id=environment_id,
)
```

The first use protects a write from overwriting someone else's change. The second pins a configuration.